Totals, counts and averages across an entire team's books are among the answers that Claude can give a venture fund's finance staff, and according to the plugin's Claude marketplace listing, the numbers are calculated by the finance operations platform Ceviche and are not estimates. The plugin that supplies them is Ceviche MCP, which gives Claude read-only access to those books.